At an energy utility, outage-summary scripts reach Claude through Claude Platform on AWS. Engineers label their role sessions however they like, and one flagged message shows a session name that looks like a colleague's initials. The developer asks how much weight that name can bear.

Less than the other field. When the beta Safety Cases API returns a flagged message on this platform, its `actor` is a `federated_actor` that names the AWS caller in two places. `provider.signed_principal` holds the ARN of the IAM principal, and AWS signs that value. `subject` holds the caller's identifier, and when it is a role session's ARN, the caller might have picked the session name.

The developer can start from `provider.signed_principal` and treat the initials as a hint. The team's own logs are the way to find who wrote the prompt.